**Two project files in Claude Enterprise, one from last spring and one uploaded well after our key went live. Same key for both in the search index?**

Not necessarily, since timing decides it. A customer-managed encryption key (CMEK) takes effect up to a day after it's added. Chats and project files that are added or updated after that moment are indexed under your key, which covers the newer file.

The older file was indexed before your key took effect, so its index content stays under Anthropic's key until the file is updated or deleted. If it has been updated since the key took effect, it's indexed under your key too.